"There's an adage in our world, if you've seen one food bank, you've seen one food bank," said Nick Davis in Anthropic's case study. The saying points to a scaling problem: food banks are separate organizations, and states set their own regulations for federal food programs such as TEFAP and CSFP. Software had to be adapted by hand for each deployment. For that reason, taking FreshTrak to other food banks at scale was the biggest unbuilt idea at Davis's organization, Mid-Ohio Food Collective.